A language school's grading service saved the ID of Claude's sandbox in a config file during setup and has sent it with every request since. One month later, all of those requests began to fail.

That ID names a container of the code execution tool, the sandbox where Claude runs Bash commands and edits files. A container expires 30 days after it was created, and a request that references an expired one gets an error instead of a restored container. To recover, send the same request with the `container` parameter removed, which yields a new container:

```python
client = anthropic.Anthropic()

response = client.messages.create(
    model="claude-opus-5-6",
    max_tokens=4096,
    messages=[{"role": "user", "content": "Compute the class average of 71, 88 and 94"}],
    tools=[{"type": "code_execution_20250825", "name": "code_execution"}],
)
new_id = response.container.id
```

This Python SDK call returns the replacement ID in `response.container.id`, which the service stores for later requests.